To have Claude fill in forms or work with JavaScript-built pages from Claude Platform on AWS, send a Messages API request to one of eleven models: Claude Haiku 5.5, Claude Sonnet 5, Claude Sonnet 5.5, Claude Sonnet 5.6, Claude Opus 4.8, Claude Opus 5, Claude Opus 5.5, Claude Opus 5.6, Claude Fable 5, Claude Fable 5.1, or Claude Fable 5.2. The request's `tools` array carries one entry of type `browser_toolset_20260801`, with no `name`. That entry declares the browser use tool, and your own browser automation carries out each call.